Anthropic's guide "How to integrate APIs seamlessly" (October 27, 2025) describes what a developer gets after pasting API documentation into Claude.ai and asking about its authentication requirements. The result, by the guide's account, is concrete implementation guidance on three matters: handling token expiration, writing refresh logic and rotating credentials. The developer receives this without parsing through pages of vendor documentation.